The call returned 200, yet Noor's nightly data job still cannot trade its token for access to the analytics workspace. The same job works fine in the organization's default workspace, which makes the failure more puzzling.

Missing membership can produce exactly this pattern. The Claude API's Add Federation Rule Workspace endpoint (`POST /v1/organizations/federation_rules/{federation_rule_id}/workspaces`) enables a workload identity federation rule for a workspace without checking whether the rule's target service account is a member of that workspace. The check happens later: token exchange into the workspace is rejected unless the target is a member. The default workspace behaves differently because the target service account is implicitly a member of it. Noor should confirm that the service account belongs to the analytics workspace, since a successful enable response says nothing about membership.